**Parsing JSON out of model replies by hand is getting tedious. Is there a typed way to do this with Claude in Swift?**

There is. In Claude for Foundation Models (beta, for Apple's Foundation Models framework on the OS 27 betas), mark a type with `@Generable`, describe its fields with `@Guide(description:)`, and name the type in the `generating:` argument:

```swift
@Generable
struct Trip {
  @Guide(description: "Destination city") var destination: String
  @Guide(description: "Length in days") var days: Int
}

let response = try await session.respond(to: "Plan a trip to Tokyo.", generating: Trip.self)
print(response.content.days)
```

The result in `response.content` is a `Trip` value, produced through Claude's structured outputs. The chosen model's capabilities must include structured output, which is true of all the package's compiled-in model constants.